Kofi edits interviews for a living and wants to know how closely a chat-based editor can inspect footage and audio before he trusts it with rough cuts. The Claude marketplace page for Cardboard, an AI video editor plugin, lists these tools for handling and analyzing media:

```
list_media
probe_media
download_media
capture_web_page
detect_scenes
detect_silence
caption_from_transcript
filmstrip
grab_frame
look
matte_media
measure_loudness
process_audio
```

Only the names are given on the page. Several line up with features Cardboard describes elsewhere in its listing: `detect_silence` with removing pauses, `caption_from_transcript` with word-by-word captions, and `capture_web_page` with editing from a link. For Kofi's audio work, `measure_loudness` and `process_audio` are the relevant entries.